Matching an error code such as the spend cap's on an in-stream Claude API error (an error event) can't rely on that code's class. Read the code, if present, and compare it. The spend cap value is `"enforced_spend_limit_reached"` (Ruby `:enforced_spend_limit_reached`, Go `anthropic.ErrorCodeEnforcedSpendLimitReached`, Rust `ErrorCode::EnforcedSpendLimitReached`). In the latest SDKs, Python reads `error_code`, TypeScript `errorCode`, C# `ErrorCode`, Java `errorCode().orElse(null)`, PHP `getErrorCode()`, Go `ErrorCode()` and Rust `error_code()`.

```python
client = anthropic.Anthropic()

try:
    with client.messages.stream(
        model="claude-opus-5-6",
        max_tokens=1024,
        messages=[{"role": "user", "content": "Hello, Claude"}],
    ) as stream:
        for text in stream.text_stream:
            print(text, end="", flush=True)
except anthropic.APIStatusError as e:
    if e.error_code == "enforced_spend_limit_reached":
        print("\nMonthly cap reached")
    else:
        raise
```